A data engineer asks Claude to write and run a script that installs a library and then fetches figures from a public statistics site. The install succeeds, but the fetch never connects. His company uses the unified Claude experience on a Team plan, where code runs in an Anthropic-managed cloud environment.

The setting to check is Allow network egress, found in Organization settings > Capabilities > Code execution. It controls which internet destinations code in that cloud environment can reach, and it offers four levels: off, package managers only, a custom list of domains, or all domains.

His symptom fits the package managers only level. To let the script reach the statistics site, an owner can switch to a custom list of domains and include that site, or choose all domains.